**We'd like Claude to look at browser screenshots that an MCP tool captures. Is that supported, and is there a catch?**

Yes, as a beta capability of the MCP connector, which links the Messages API to remote Model Context Protocol servers. Send `mcp-client-2026-11-21` as your only MCP beta header. In Python:

```python
import anthropic

client = anthropic.Anthropic()
response = client.beta.messages.create(
    model="claude-opus-5-6",
    max_tokens=4096,
    messages=[{"role": "user", "content": "Screenshot the login page."}],
    mcp_servers=[{
        "type": "url",
        "url": "https://example-server.modelcontextprotocol.io/sse",
        "name": "browser",
        "authorization_token": "YOUR_TOKEN",
    }],
    tools=[{"type": "mcp_toolset", "mcp_server_name": "browser"}],
    betas=["mcp-client-2026-11-21"],
)
```

The catch is indirect prompt injection: each image reaches `claude-opus-5-6` before your code can inspect it, and it may contain text meant to steer the model. Connect only servers you trust. The API also leaves images out in some cases, substituting a `text` block.